**Q: Sales wants to promise Linked billing to every prospect who "has Claude." Anyone with a Claude login can turn it on, can't they?**

No, two conditions limit it. Linked billing, the Claude Platform OAuth feature through which a customer's Claude organization pays for usage in your product, is only for customers whose Claude organization pays Anthropic directly. That is the first thing sales should confirm.

The second concerns the individual. Approving your app takes the Admin role or the Billing role in the customer's organization, and a person who holds neither can't approve. Have sales ask the prospect who holds one of those roles. It's also worth telling them that Claude Platform OAuth is a prerelease Beta Service that can change and might not be suitable for production use.